**Trace ID plus span ID: counting a Claude span once**

Trace ID plus span ID is the pair to deduplicate on when working with Claude OpenTelemetry spans. A trace is the full record of one request, and a span is one step within it. A span can arrive more than once, with a retried delivery being one cause. Where the observability platform doesn't remove duplicates, treat all copies that share both IDs as one span and count it a single time.